**Questions and answers on item's CRM context and object tools**

*What data does item bring to Claude?*
According to its Claude marketplace listing, item connects live context from contacts, companies, deals, lists, saved views, notes, and relationship history. These are kinds of CRM data, where CRM means customer relationship management.

*What is that context supposed to let the assistant do?*
The listing says the assistant "can answer account questions, find the right records, and help move work forward without jumping between tabs."

*Which kinds of work does item claim to support?*
Four are named: research, planning, follow-ups, and customer-facing work. The listing says that item turns scattered CRM data into usable context for them.

*Which item tools deal with CRM objects?*
Seven tool names refer to objects. Four of them use verbs for finding or looking things up:

- `search_objects`
- `get_object`
- `list_object_types`
- `get_object_schema`

The other three use verbs for making changes:

- `create_object`
- `update_object`
- `delete_object`

*How do those names relate to the stated goals?*
Going by name, `search_objects` and `get_object` line up with the goal of finding the right records, while `create_object`, `update_object`, and `delete_object` are the object tools whose names describe changing data.

*Is there a tool that is not named for a kind of record?*
Yes. item also provides `ask_item_assistant`, which appears first in the tool list on item's Claude marketplace page.